In a trial of Claude Fable 5.2, a music-notation app's developer discards any attempt that ended early and scores only the rest. A colleague asks whether Anthropic's SWE-bench Pro figures for that model were counted so generously.

They were counted more strictly. Anthropic ran Claude Fable 5.2 once at `low` effort and once at `high`, its default on the Messages API, both with a cap of 16,384 tokens per turn. The cap cut off 8 of the 463 attempts at `high` and none at `low`, and cut-off attempts count as failures. A safety monitor in the evaluation environment stopped one more `high` attempt before it finished. That attempt also counts as a failure, although its changes had passed the tests; omitting it would give 96.5% for `high`.

For a comparable trial, the developer keeps unfinished attempts in the total and marks them failed.